The missing statement, in the siege skill of the math-proof plugin, is the one unproved claim that would complete the judge's chain to the goal. It must be written out in full and self-contained: every quantifier, every object defined, and every hypothesis of the problem it may use. A statement stripped of a hypothesis it needs becomes false, and its refutation then discredits a sound line. It may carry restrictions of its own only if the chain shows, citing PROVED entries, that everything outside them is settled; otherwise it is a special case.